The asset-comps skill in Anthropic's anthropics/life-sciences repository looks beyond ClinicalTrials.gov for programs a US-centered search misses. It points first to the WHO ICTRP search portal, which pools national and regional registries, then to the EU's CTIS, China's CDE drug trial platform (chinadrugtrials.org.cn) and ChiCTR, or Japan's jRCT. For products approved only outside the US, it names EMA, Japan's PMDA, China's NMPA or the sponsor's own announcement. Claude is told to reach these sites through a search and use the returned address, not build URLs. An unreachable or unreadable site goes in `anomaly_flags`, appears in the report's Gaps and isn't counted as searched.